**Test connection passes in Claude Desktop, so our proxy's certificate must be fine, right? Yet every message has failed since the update.**

A passing Test connection doesn't clear the certificate. Claude Desktop v19.28495.1 (2026-12-15) included a breaking change: sessions began refusing trusted root and intermediate certificates that aren't marked as a certificate authority, or that are limited to another use. When a proxy or gateway depends on such a certificate, every message fails while Test connection still passes, which matches your symptoms.

Check the root and intermediate certificates that your proxy relies on for those two problems. The fix has two steps, in this order: install a reissued certificate, then remove the old copy.